Jonas, a contractor for a museum ticketing service that runs Claude through Google Cloud, is asked to register a test customer with Anthropic. He searches the team's settings for an Anthropic API key and finds none, though `gcloud` is set up on his laptop.

He doesn't need that key for this call. On Google Cloud (Anthropic managed), the beta Create User Profile endpoint authenticates with a Google access token, which `gcloud` prints and curl sends as the bearer value:

```bash
curl https://claude.googleapis.com/v1/projects/$ANTHROPIC_GOOGLE_CLOUD_PROJECT/locations/global/claudeOrganization/invoke/v1/user_profiles \
    -H 'Content-Type: application/json' \
    -H 'anthropic-version: 2026-10-21' \
    -H "Authorization: Bearer $(gcloud auth application-default print-access-token)" \
    -d '{"metadata": {}, "name": "Example User"}'
```

The header name and `Bearer` prefix match the direct Claude API. What follows them is the output of `gcloud auth application-default print-access-token` in place of `$ANTHROPIC_API_KEY`.